A developer at a travel booking company uploads five plugin versions in a minute, well below the 60 writes per minute she planned around. One upload still comes back as "too many requests", and she suspects a counting bug.

The Plugins API for Claude Enterprise organizations returns `429` for reasons beyond the per-minute request limits. An upload, a change of the served version (the version members get), or a marketplace validation can return `429` with `retry-after` when the service briefly has no capacity for another one. An upload also returns `429` when the organization has exceeded its content-scan rate.

Her pipeline doesn't need to tell these causes apart. All of them are handled the same way as an ordinary rate-limit response: wait the number of seconds in the `retry-after` header, then retry. A single `429` handler around uploads, served-version changes and validations covers each case.